**Q: One of our developers walked away from an SSH remote session in Claude Desktop and came back to find that Claude had picked up and kept running commands. Is that expected?**

Yes. In an SSH remote session the Claude Code engine runs on the host, and if that engine ends partway through a turn, Claude Desktop can launch a new engine and instruct Claude to carry on, whether or not anyone is at the device. The resumed turn inherits the session's permission mode, to the extent your managed configuration still permits it. In auto mode or bypass permissions mode, that means commands and tool calls can run with no approval prompt. To limit what Claude can run without asking, use the `disableBypassPermissionsMode` and `autoModeEnabled` keys in your managed configuration.